`STACK.md` is the capability-to-connection map in Anthropic's On-Call Kit (GitHub repository anthropics/oncall-kit), a reference implementation that puts Claude in a team's incident channel. It is the only file in the kit that names vendors. The kit's skills, which are markdown instruction files telling Claude how to do one job, refer to capabilities such as the metrics source or the pager. `STACK.md` binds each of those capabilities to an actual tool connection, for example `metrics` to a Datadog connection.